**Q: If Claude Fable 5.1 gives Claude Opus 5.5 hints, Opus should flail less and burn fewer tokens. Did that show up in any measurement?**

Barely. On Anthropic's internal agentic-coding benchmark of 370 repository tasks, Claude Opus 5.5 at `high` effort acted as the executor (the model doing the work), with the released Claude Fable 5.1 as the advisor it could consult. The pairing scored 90.1% at $2.92 USD per attempt.

The executor's share was $1.36 USD and the consultations cost $1.55 USD. Claude Opus 5.5 alone at `high` cost $1.38 USD per attempt, so the advice trimmed only about two cents from the executor. Nearly the whole consultation bill was added spend, and more than half of each attempt's cost went to the advisor. For reference, Claude Opus 5.5 alone at `high` solved 88.4% of attempts.